Every ~10k tokens, or after 3+ tool calls, are examples of natural breakpoints at which a Claude API application can refresh its running summary of a conversation. Refreshing after each new turn is the alternative schedule. Either one only begins after a first summary exists, and that summary is created once the conversation crosses an initial soft token limit. These schedules are the update triggers for instant compaction, the background session memory technique in the Claude Cookbook's Python recipe "Session memory compaction".